**Can I just prompt for JSON, since the schema parameter is blocked?**

*Structured outputs give a 400 when citations are on. My workaround for `claude-opus-5-6` on the Claude API: skip the parameter and put "Return only a JSON object, no other text." in the system prompt. No error so far. Good to ship?*

Hold off. The lack of an error is misleading: the API accepts that request, but the reply might arrive with few citations or none at all. The risk is the same whether the JSON-only instruction sits in the system prompt or in a user message, so avoid it in both places.

A better route to structured data is to ask for one line per field in the form "field: value", with the document cited for each line. Convert those lines to JSON in your application afterward.